**Naming the one identity allowed, or the one excluded**

A policy statement can admit a single source identity (the `aws:SourceIdentity` value) or turn a single one away, and the Enterprise Frontier Safeguards (EFS) Terraform file for Amazon S3 does both. The transcripts role takes the first approach in all of its S3 statements, each matching an exact value such as `anthropic-efs-transcripts-check`. The review role takes the second for writing, reading and `s3:ListBucket`, where `anthropic-efs-review-removal` alone is barred. In the review-only copy, the exact match is written as `StringEquals` and the exclusion as `StringNotEquals`.